A consultancy builds the same shipment tracking assistant for several clients, each of whom buys Claude through a different cloud. The design has Claude check dozens of parcels from one script, and the architect asks where that will run and whether it is still experimental.

The design relies on programmatic tool calling, which lets Claude call your tools from code in a code execution container. Its status is stable on four platforms:

- Claude API
- Claude Platform on AWS
- Claude Models on Google Cloud (Anthropic managed)
- Microsoft Foundry (hosted on Anthropic)

The qualifiers in parentheses matter, so the architect confirms that a Google Cloud client uses the Anthropic managed offering and that a Foundry client uses the one hosted on Anthropic. The feature also needs a supported model, such as `claude-sonnet-5-6`, and the code execution tool at `code_execution_20260120` or later.